**Q: I'm new to this. When our staff sign in with Google in Claude Desktop, they have to pick an account first. Can I fill that in for them without a separate config per person?**

Yes, with a login hint. In Claude Desktop on 3P (third-party inference) with Google Cloud's Agent Platform, formerly Vertex AI, the string key `inferenceVertexOAuthLoginHint` pre-fills Google's account chooser and forwards the user to your federated identity provider (IdP). It has been available since version 1.12603.0.

One value can serve everyone, because `{username}` in the value expands to the OS login name. If your account names match OS logins, a value such as `{username}@example.com` becomes `jsmith@example.com` for a user whose OS login name is `jsmith`.